**Keeping a rarely used server's tools out of the way**

Jonas connected Claude Code to a design-system server through the Model Context Protocol (MCP). The server offers dozens of tools, and he needs them perhaps once a week. His workaround was to remove the server from his configuration and add it back on the days he wanted it.

A per-server setting fits better. Claude Code 2.1.287 (October 1, 2026) changed `alwaysLoad: false` on an MCP server so that it defers all of that server's tools behind tool search, where Claude finds them by searching. Jonas leaves the server configured and sets `alwaysLoad: false` in its config.

A related improvement followed in version 2.1.288 (October 2, 2026): in cloud sessions, a new conversation's first turn stopped waiting for a stdio MCP server whose config sets `alwaysLoad: false`.